A peak and a gene can be at most 100,000 bp apart, by default, to be linked in the bio-research plugin's outline for connecting ATAC peaks to nearby genes. The outline expects a trained MULTIVI model and a MuData object, and its intended output is a DataFrame of peak-gene links. It is not finished code: the step that correlates accessibility with expression is left as a comment, because it needs genomic coordinates. The scvi-tools skill's MultiVI reference gives this sketch the following signature:

```python
def link_peaks_to_genes(model, mdata, distance_threshold=100000):
```